**Q: How do I approve or reject a request for a higher spend limit with the Anthropic Python SDK? And can one handler process both results?**

Use `approve` and `deny` on the beta resource `client.beta.organization.spend_limits.increase_requests`. Each takes the `spend_limit_increase_request_id` first, followed by `**params`.

`approve(spend_limit_increase_request_id, **params)` sends POST /v1/organizations/spend_limit_increase_requests/{spend_limit_increase_request_id}/approve and returns `IncreaseRequestApproveResponse`. Rejection is spelled `deny`: `deny(spend_limit_increase_request_id, **params)` posts to the same path ending in /deny and returns `BetaSpendLimitIncreaseRequest`.

Because the two return types differ, a shared handler has to account for both. The result of `deny` has the same type that `retrieve` returns, while the result of `approve` has a type of its own.